**Workers or sandboxes first?**

*Mid-restore on self-hosted Claude Managed Agents. Server's up, records corrected. I stopped our own workers earlier. What order do things come back in?*

Workers that you stopped come first, then the sandboxes. Be aware that starting the sandboxes permanently deletes the `/workspace` files of sessions created since the backup, so copy anything you need beforehand.

On Kubernetes, run this from the old archive's top directory, once per environment with its own Helm release name, namespace, and sandbox values file:

```bash
helm upgrade cma kubernetes/chart --namespace cma -f cma-values.yaml --wait
```

On Docker Compose, go to your first terminal rather than the one pointed at your server as a client, and start the rest of the stack:

```bash
docker compose up --build -d
```